**Q: Finance wants a guarantee that one Claude agent run can't keep spending. A coworker says `task_budget` handles that. Is he right?**

No. `task_budget` on the Messages API is advisory and counted in tokens: the model uses it to pace itself within one agentic loop. The hard limit is a different feature, the session budget in Claude Managed Agents, which is a dollar-denominated cap on one session that the platform enforces. You set it when creating the session (Python SDK):

```python
session = client.beta.sessions.create(
    agent=AGENT_ID,
    environment_id=ENVIRONMENT_ID,
    budget={
        "type": "limit",
        "max_list_cost": {"amount": "1000", "currency": "USD"},  # cents: $10.00
    },
)
```

The amount is in cents, so `"1000"` means $10. The cap is measured at public list prices and bounds new work: the request that crosses it still completes, so the final cost can land somewhat above it.